# Questions and answers about Reclaim.ai for Claude

**Does Reclaim.ai work with Outlook, Google Calendar or both?**
Both are covered. The Reclaim.ai listing in the Claude marketplace names Microsoft Outlook and Google Calendar as supported.

**Is it meant only for office calendars?**
No, its tagline reads "Advanced scheduling for personal and work calendars." The listing presents Reclaim.ai as intelligent time management brought directly into Claude.

**Do calendar edits take effect without the user seeing them?**
According to the listing, every calendar change is drafted first for the user's holistic review. Before applying an optimized schedule, the user can opt to view it visually.

**Are there tools for tasks as well as for events?**
Eight of the tool names in the listing refer to tasks. Three include the product name: `create_reclaim_task`, `delete_reclaim_task` and `search_reclaim_tasks`. Two are retrieval-style names, `get_at_risk_tasks` and `get_suggested_tasks`. The last three are `start_task`, `stop_task` and `log_task`.

**Which task tools form natural pairs?**
By name, `create_reclaim_task` sits opposite `delete_reclaim_task`, and `start_task` sits opposite `stop_task`.

**Is any task tool name plural?**
Three are, and they are the search and retrieval names: `search_reclaim_tasks`, `get_at_risk_tasks` and `get_suggested_tasks`. The other five task tools end in the singular `_task`.